Wen maintains a fleet of data-cleaning agents and wants a report showing how hard each one is set to work, even though she never chose a level for most of them. Claude Managed Agents records this in `model.effort`, which controls how hard Claude works on each inference call. There are five levels: `low`, `medium`, `high`, `xhigh` and `max`.

The agent returned by `POST /v1/agents` (beta; send `managed-agents-2026-04-01` in `anthropic-beta`) always includes the setting. If no level was supplied, it is resolved to the per-model default at the time the agent is saved, so the response shows a concrete level. The value is an object rather than a bare string:

```json
"effort": {"type": "high"}
```

Her report should therefore read the `type` inside `model.effort`.